`ANTHROPIC_API_KEY` and `ANTHROPIC_AUTH_TOKEN` are the environment variables from which the default client in Anthropic's SDK reads an Admin API key or an access token. While `ANTHROPIC_API_KEY` is set, the SDK and the `ant` CLI use the key and not the token. After it is unset and the token is exported, both send that token on every call made in that shell, whichever CLI profile is active.

```bash
unset ANTHROPIC_API_KEY
export ANTHROPIC_AUTH_TOKEN=$(ant auth print-credentials \
  --profile admin --access-token)
```